**Q: I added a Model Context Protocol server to my Claude Managed Agents agent through an update and it was rejected. What did I miss?**

Check first whether anything in `tools` refers to the new server. The beta Update Agent endpoint (`POST /v1/agents/{agent_id}`) requires every entry in `mcp_servers` to be referenced by an `mcp_toolset` in the agent's resulting `tools`, meaning the tools it has once the update is applied. Unreferenced servers are rejected.

Two other rules apply to `mcp_servers`: server names must be unique, and the maximum is 20 servers. The parameter is also a full replacement, so list the servers you want to keep alongside the new one. An empty array or `null` clears the list, and omitting the field preserves it.